Someone who holds an Interactive Brokers account and wants to manage that portfolio by writing plain-language requests can link the account to Claude. The integration that makes this connection appears in the Claude marketplace under the name Interactive Brokers (IBKR), where it carries the tagline "Trade, invest, analyze, and manage global markets."